Amara tracks adoption at a marketing agency and notices that chat and Cowork spending have both dropped on her dashboard, although her colleagues seem as busy with Claude as ever. Her dashboard filters the legacy Claude Enterprise cost report, `GET /v1/organizations/analytics/cost_report`, to `chat` and `cowork` only.

The missing usage may sit under the product value `chat_cowork_unified`. This is Chat and Cowork unified, meaning Cowork's features inside claude.ai chat. When a member has it turned on, that member's chat and Cowork usage is reported under this value instead of `chat` or `cowork`. Amara can check with `group_by[]=product`, or add `products[]=chat_cowork_unified` to her filter. The value is accepted as a filter only where Chat and Cowork unified is available.

The report needs a Claude Enterprise plan and the `read:analytics` scope. `GET /v1/organizations/analytics/cost` is the endpoint for new integrations.